**Decision guide: handling gaps in an S&P Global tear sheet**

The tear-sheet skill in the S&P Global plugin (anthropics/financial-services on GitHub) gives Claude a specific response for each kind of missing or doubtful information in a company profile. Several of them come from its ten Data Integrity Rules, which override everything else in the skill.

**The S&P Global tools don't return a financial figure.** Label it "N/A" or "Not disclosed" and keep the row; silent omission is not allowed. Training knowledge cannot fill the gap, since it may be stale or wrong, and the S&P Global tools are the only source for financial data.

**A derived metric fails an arithmetic check.** Recalculate from raw data. If it is still inconsistent, show "N/A" in place of an incorrect number, because quiet math errors destroy a tear sheet's credibility.

**An intermediate data file is missing or empty.** During the verification step before document generation, where each file is read separately and a summary is printed, a missing file that the current audience type expects triggers a warning only. Continue, and cover the gap with "N/A" and section skipping.

**A transaction's value is in question.** If the M&A tools returned a deal value, print it. Reserve "Undisclosed" for transactions where the tools genuinely return no value.

**Both trailing and forward multiples came back.** Show both. Forward (NTM, next twelve months) multiples are the primary valuation reference for equity research, IB/M&A and corp dev audiences.

**A template has a management section.** Omit it entirely. According to the skill, no S&P Global tool returns executive or management data, so names, titles and biographical details must not be supplied from training data. Ownership structure (institutional holders, insider %, PE sponsor) may appear only if the tools return it, gated with "data permitting."